**Q: Our runbook from a while back treats `/v1/organizations/tunnels/{tunnel_id}/rotate_token` as the long-term way to rotate MCP tunnel tokens. That's still safe to depend on, right?**

No, not for the long term. `POST /v1/organizations/tunnels/{tunnel_id}/rotate_token` is an Admin API endpoint that is now marked deprecated. It has been superseded by `/v1/tunnels` on the Claude API, and it will be removed after a migration window. Your existing integration still functions while that window is open, provided it sends the `mcp-tunnels-2026-05-19` beta header and has the `org:manage_tunnels` scope. Update the runbook to say the endpoint is temporary, and plan a move to `/v1/tunnels` before the removal happens.